Get Connector Request Block, in the Claude API's beta Connectors API, can be called with curl to fetch the block that stops members from asking for one directory connector:

```bash
curl https://api.anthropic.com/v1/organizations/connector_request_blocks/$DIRECTORY_CONNECTOR_ID \
    -H 'anthropic-version: 2026-10-21' \
    -H 'anthropic-beta: ce-connectors-2026-09-16' \
    -H "Authorization: Bearer $ANTHROPIC_API_KEY"
```

`$DIRECTORY_CONNECTOR_ID` holds the connector's `mcpd_`-prefixed directory listing ID. The beta header is required, and without it the call returns `404`. Only Claude Enterprise organizations have access, not Claude Platform (Claude Console) organizations or those with HIPAA readiness enabled.